**What makes the content scan reject a plugin archive outright, before it even looks at the contents?**

That outcome appears in the Plugins API as `status` `errored` with `reason` `scan_invalid_archive` (with hyphens if the request sends the `ce-plugins-2026-09-01` beta). Known causes include very repetitive content and two file paths that differ only in letter case, Unicode normalization, or trailing dots and spaces.

The path collision can happen in a plugin synchronized from Git, for example when `Read.md` sits beside `read.md`. Rename one of the two files.

Whatever the cause, running the scan again does not help. Change the files and then store a new version.